When a project needs MP4, M4A or transcript assets produced and managed by Zoom once a meeting has ended, the recommended route is cloud recording plus webhooks. When the bot has to hold the raw PCM/YUV media (audio and video respectively) or pass it straight into an AI pipeline, raw recording is recommended instead. This advice comes from the Linux Meeting SDK skill, `meeting-sdk/linux`, in the partner-built Zoom plugin in anthropics/knowledge-work-plugins.